**Does `effort` nest under `thinking`?**

*Code review question. A teammate put `effort` next to `display` in the `thinking` object for Claude Opus 5.6. It looks tidy, but is it correct?*

Only `display` belongs there. In a Messages API request body, `effort` lives in `output_config`, a separate top-level object that sits beside `thinking`:

```json
{
  "model": "claude-opus-5-6",
  "max_tokens": 16000,
  "thinking": {"type": "adaptive", "display": "summarized"},
  "output_config": {"effort": "high"},
  "messages": [{"role": "user", "content": "What is 27 * 453?"}]
}
```

So `thinking` holds `type` and `display`, while `output_config` holds `effort`. Claude Opus 5.6 always thinks and defaults to `medium` effort, which makes the `output_config` line the part that raises its thinking depth to `high`.